The tres-rollup-rules skill, in the TRES Finance plugin for Claude Code, names each new rollup rule by matching the organization's existing convention first. Claude studies the names of the organization's Active and Pending rules and infers the separator, the field order, the casing, and how direction, fees and interval are denoted. Names are to be human-readable and unique within the proposal set. The same name appears in the HTML report, in the proposal table and in the `name` field of the create mutation.